Server-side compaction shortens a long Claude API session by replacing its older turns with a summary that the model writes. Producing that summary is a generation like any other and takes time, so the main latency question is which turn has to wait for it. After compaction the model sees the summary in place of the original turns, which makes it necessary to check recall of earlier content on an eval.